A true-crime podcast's research tool resends declined questions to a second model using hand-written code. To make up for lost time, the developer plans to switch on quick mode for the resend, even when the original request never used it.

On the Claude API, that change breaks something. In a retry that you write yourself after a refusal, adding `speed` makes a credit token invalid, while deleting `speed` keeps it valid. If the tool relies on a credit token, the retry must not gain a `speed` field.

When the original request used fast mode (`speed: "fast"`), there are two choices:

- Delete `speed` to retry at standard speed.
- Keep `speed`, but only where you have fast mode on the fallback model, and send any beta that it needs.

For originals sent without `speed`, the research tool should leave the retry without it.